An engineering manager at a logistics company wants the warning about debug prints to prompt some thought instead of only flagging the line. He asks where the wording of such a warning lives and what a sample one says.

In the hookify plugin from the GitHub repository anthropics/claude-plugins-official, a rule is a markdown file. Its YAML frontmatter holds the settings, and the markdown body underneath is the message shown when the pattern matches. The example rule `warn-console-log`, in `plugins/hookify/examples/console-log-warning.local.md`, has this body:

```markdown
🔍 **Console.log detected**

You're adding a console.log statement. Please consider:
- Is this for debugging or should it be proper logging?
- Will this ship to production?
- Should this use a logging library instead?
```

Under the heading "Console.log detected", the message raises three questions: debugging versus proper logging, whether the statement will reach production, and whether a logging library should be used instead.